Writing protocol Sections 8-11 with Anthropic's clinical-trial-protocol skill (anthropics/healthcare repository) depends on earlier output. Sections 1-5 must be in `waypoints/02_protocol_foundation.md` (Step 2) and Sections 6-7 in `waypoints/03_protocol_intervention.md` (Step 3). The research summary `waypoints/01_clinical_research_summary.json` is needed too. Two metadata files carry conditions: `waypoints/02_protocol_metadata.json` has to show step_3_status "completed", while `waypoints/intervention_metadata.json` has to include Step 2's `protocol_template` field. With the calculator `scripts/sample_size_calculator.py`, these make the six prerequisites of Step 4, "Clinical Protocol Operations and Statistics".